**Do all my Agent Skills get pasted into Claude's prompt in full at the start?**

Only their metadata does. At startup, the `name` and `description` from each Skill's YAML frontmatter (the metadata header of `SKILL.md`) are loaded into the system prompt.

The rest stays on disk. Skills run in a code execution environment that provides filesystem access, bash commands and code execution. When Claude needs `SKILL.md` or any other file in the Skill directory, it opens that file on demand with bash Read tools. With several Skills installed, Claude therefore begins with every name and description, and reads the body of a Skill's instructions once that Skill becomes relevant.